**Q: So the role I pick in `/matter-intake` actually changes how the risk gets analyzed later? It's more than a label?**

Correct. In Anthropic's litigation-legal plugin, from the claude-for-legal repository, the role that `/matter-intake` records during identification drives downstream skills. The role is one of `plaintiff | defendant | claimant | respondent | investigated`. For a matter in plaintiff posture, risk triage is routed to case value and contingency economics. For a matter in defense posture, it is routed to exposure, reserves and insurance tender. The skill also tells Claude to confirm or ask for the role and never to silently assume a posture that the practice profile hasn't set.